**Q: Our admin controls plugins and hasn't enabled the Sales one in Claude Cowork. Does that mean I can't do account health tracking yet?**

No, the plugin is optional for account tracking. If your admin manages plugins and the Sales plugin isn't available yet, skip it and give Cowork a plain prompt asking for the health summary, which works without the plugin.

What the Sales plugin adds is a starting point. It provides skills for account research, call prep, pipeline review and account health. It ships with `/pipeline-review` and other customer success skills that are already structured to weigh usage, tickets and sentiment into one call on the account.